**Handoff memo: taking over our Access Transparency monitoring**

Welcome to the rotation. Access Transparency on Claude Platform writes an `anthropic_access` event to our Compliance API Activity Feed each time an Anthropic employee views our covered content, meaning eligible prompts and responses. This request lists those events:

```bash
curl --fail-with-body -sS -G \
  "https://api.anthropic.com/v1/compliance/activities" \
  --data-urlencode "activity_types[]=anthropic_access" \
  --data-urlencode "limit=50" \
  -H "x-api-key: $ANTHROPIC_COMPLIANCE_ACCESS_KEY" \
  -H "anthropic-version: 2026-10-21"
```

**Expect late arrivals.** Delivery can trail the access by as much as 2 business days. Our SIEM alerts and scheduled exports look back that far on purpose, so please leave the window as it is. The feed is not a real-time alerting channel.

**Word quiet periods carefully.** No events means that nobody at Anthropic viewed our covered content. It does not mean the content went unprocessed, since Anthropic's automated safety systems and classifiers keep running as part of normal operation.

**Know where reliable coverage starts.** Content written to the Claude API on or after our enrollment date is covered. An event about older content can still turn up, but Anthropic does not guarantee retroactive coverage, so silence about pre-enrollment content proves little.

**When an event lands,** take the `msg_...` value in `resource_details.id` and search our request logs for it. The search works because our services save the `id` field from every Messages API response body. A service that drops that field leaves nothing to match.

**For status questions,** go to the Anthropic account representative. That person handles requests for Access Transparency and can also confirm whether an organization already has it enabled.